**`image_tag` and gateway upgrades in the Claude Gateway Terraform module**

`image_tag` is the input in `terraform.tfvars` that has to be bumped when shipping a new gateway version with the Claude Gateway Terraform module for Cloud Run. Terraform does not build the image, so the operator first reruns the docker build and push under a new tag, then updates `image_tag` to that tag. A bare re-apply under an unchanged tag does not roll a new revision.